**I'm mapping out the Chatbase MCP server for our team. Beyond agents and sources, what tools are there for conversations and tickets, and is anything else listed?**

For conversations, the Chatbase MCP server lists `chatbase_search_conversations`, `chatbase_export_conversations` and `chatbase_update_conversation`. For help desk tickets, it lists `chatbase_list_tickets`, `chatbase_create_ticket_message` and `chatbase_update_ticket`. Three more tools appear on the Claude marketplace entry as well: `chatbase_chat`, `chatbase_open_app` and `chatbase_whoami`. When planning, note that export is off by default on this server and that the user chooses permissions per resource, with read-only access supported.